**Monitoring a Claude Code self-hosted runner**

Operators who want to see refused model requests, or how sessions are released, got metrics for both on December 9, 2026. From that date the self-hosted runner also warned at startup about unreadable host config and about hooks unable to run. These additions shipped in Claude Code 2.1.341, together with a page on the orchestrator at `/readyz` and the option `--health-host 127.0.0.1`.